Every month a crossword publisher drafts thousands of clues in one bulk submission. Before sending it, the editor's helper script should print the company's ceilings for bulk work and skip everything about individual models.

Claude Platform's Rate Limits API handles this with the `group_type="batch"` filter on the organization list endpoint. The Python SDK's default client reads an Admin API key from `ANTHROPIC_API_KEY`; a key scoped to a single workspace won't work.

```python
rate_limits = anthropic.Anthropic().organization.rate_limits.list(group_type="batch")

for entry in rate_limits:
    models = f" ({', '.join(entry.models)})" if entry.models else ""
    print(f"{entry.group.type}{models}")
    for limit in entry.limits:
        print(f"  {limit.type}: {limit.value}")
```

The outer loop fetches more pages automatically. `entry.group.type` names the category, and the `if entry.models` guard skips the join when an entry has no model list. The inner loop reads each limiter's `type` and `value`.